Two questions that a host application may ask got answers in version 0.3.323 of the Claude Agent SDK for TypeScript, each through an alpha feature. To learn whether a machine policy source may exist yet failed to load, the host reads `machinePolicy.didNotLoad` from what `resolveSettings()` returns. To learn which models are blocked by a `deniedModels` list, under the entry rules that Claude Code itself applies, the host calls `matchDeniedModels()`.